Monday morning finds Adaeze, a support agent for a bicycle rental service, with a pile of customer cases assigned to her. She needs to decide which to handle first, catch up on one long-running complaint, and hand her manager an overview by noon.

All three jobs are among the uses listed for Zendesk MCP Bridge, a Claude marketplace plugin that brings live Zendesk Support workflows into Claude. With it, users can prioritize assigned tickets, which covers her pile. They can investigate ticket conversations and history, which covers the old complaint. They can also create support summaries from live ticket data, which gives her the overview.

Adaeze does this work using her existing Zendesk account and permissions. Before any of it, enrollment in the Zendesk Bridge Open EAP is needed, from Zendesk Admin Center > AI > External AI.